**An error after rating a reply can point to the collector**

A user of Claude Desktop on third-party (3P) whose rating of a reply fails gets an error, and that is the only error the app displays when the organization's telemetry collector is unreachable or rejecting requests. Everyone else can continue using the app with no visible sign of trouble. Meanwhile, the OpenTelemetry export discards the batches affected by the failure.